**Q: I'm new to diligence meetings and nervous about how to actually run the questioning. Does dd-meeting-prep offer any technique?**

It offers four pieces of interviewing advice. The dd-meeting-prep skill, in the private-equity plugin of Anthropic's anthropics/financial-services repository, says to lead with open-ended questions, letting management talk and then following up on specifics. Its second rule is "Don't lead the witness": ask neutral questions, not ones phrased like "isn't it true that...". Third, it advises taking notes on body language and confidence levels, not just on the answers themselves. The fourth point concerns the close, where the skill says always to end with the same question: "What haven't we asked about that we should?"